**`fallbacks: "default"` and speed**

In Claude API server-side fallback, which retries a refused request on another model, `fallbacks: "default"` is the option used in place of naming fallback models yourself. With it, no entry can set `speed`, the field that chooses between fast mode and standard speed. Controlling the speed of fallback attempts requires naming your fallback models explicitly and setting `speed` on their entries.